Context window capacity on Claude Platform reaches up to 1M tokens, depending on the model. Most Claude models offer the full 1M-token window, while some have a 200k-token window. That capacity is shared: it must hold the conversation history as well as the new output Claude generates. The All models table lists each model's context window and output limit.